Leaving the region out of your code is possible with the beta SDK client for Claude Platform on AWS, provided the client can find one elsewhere. It checks the `AWS_REGION` environment variable, and all SDKs but Java go on to `AWS_DEFAULT_REGION`. The TypeScript and Rust SDKs add a further step, the AWS config file, while Java looks at the environment only when `AwsBackend.fromEnv()` is called. To skip the search, set the option directly: `.region()` (Java, Rust), `AwsClientOptions.AwsRegion` (C#), `AWSRegion` (Go), `awsRegion` (TypeScript, PHP) or `aws_region` (Python).